Claude Enterprise, which Thomson Reuters adopted as a core internal AI capability, was described by the company's CTO, Joel Hron, as providing "the security posture, administrative controls, and reliability you need in a global enterprise environment." Speaking with Anthropic, Hron called the company strong believers in the product and said it had given them confidence in areas like data isolation, security controls and administrative oversight.